The launch-watcher agent in Anthropic's claude-for-legal Product Counsel Plugin treats age-related language in launch tickets as two separate privacy triggers. The words "under 13", "children" or "COPPA" trigger a children's privacy review. The words "teen", "minor", "13-17", "age-appropriate" or "student" trigger a teen / age-appropriate-design review instead. The agent file explains the split by describing the second kind of review as "different regime, different calibration".